**`selfClosed` (srt Windows profile grant)**

`selfClosed` appears in the report of the Windows (alpha) profile read grant of Anthropic Sandbox Runtime (srt). It marks an exclusion whose deny cannot be written but whose own access list gives the sandbox account no read, neither on the object itself nor, for a directory, in what it hands down. The finding is established for the directory and what it hands down, not for every object already inside. One of those may carry an allow of its own, and an excluded store is not walked.